Guessing at the cause of a prompt cache miss is unnecessary on Claude Platform. If a request that was meant to hit the cache did not, the Claude API has a feature for learning the reason, and its name is cache diagnostics. Both the procedure and the question of whether a beta header is required are handled at `https://platform.claude.com/docs/en/build-with-claude/cache-diagnostics.md`.